**`SubscriptionsListenRequest` schema**

`SubscriptionsListenRequest` opens a long-lived notification channel in the Model Context Protocol (MCP), as defined by SEP-2575 (Final, created 2025-06-18). Its params hold `_meta` and a required `notifications` object. The SEP is a historical record, and the current specification is authoritative. In TypeScript:

```ts
export interface SubscriptionsListenRequest extends Request {
  method: "subscriptions/listen";
  params: {
    _meta: {
      "io.modelcontextprotocol/protocolVersion": string;
      "io.modelcontextprotocol/clientInfo": Implementation;
      "io.modelcontextprotocol/clientCapabilities": ClientCapabilities;
      // ... other meta fields
    };
    notifications: {
      toolsListChanged?: boolean;
      promptsListChanged?: boolean;
      resourcesListChanged?: boolean;
      resourceSubscriptions?: string[];
    };
  };
}
```